# Hostnames in an MCP tunnel: route keys and certificate names

In MCP tunnels on Claude Platform, a research preview feature, a hostname of the form `<route>.<tunnel-domain>` matters in two places. It selects the upstream MCP server, and it must be covered by the server certificate that the tunnel proxy presents during inner TLS.

## Selecting the upstream

The proxy's `routes` field maps names to upstream URLs. Lookup begins with an exact comparison of the incoming hostname against the keys. If nothing matches, the proxy removes the `tunnel_domain` suffix and compares the subdomain that remains. `tunnel_domain` holds the base domain assigned to the tunnel, and it is what makes a short key such as `wiki` usable. Bare subdomain keys require it, and a proxy with an empty `tunnel_domain` needs every key spelled as a full hostname.

The path and the query string play no part in the choice. They pass to the upstream MCP server exactly as received.

## Covering the name in the certificate

The server certificate's Subject Alternative Name (SAN) has to contain a DNS name matching `<route>.<tunnel-domain>`. With the placeholder domain `tunnel.example.com`, the route `wiki` needs a name matching `wiki.tunnel.example.com`. The wildcard `*.tunnel.example.com` covers every route at once.

A matching SAN is one requirement among several for a certificate issued through your own PKI. A CA registered with the tunnel must sign it directly, without intermediates, and its `AuthorityKeyIdentifier` must match that CA's `SubjectKeyIdentifier`. If it carries `ExtendedKeyUsage`, the extension includes `serverAuth`. It must be inside its validity period and use RSA of at least 2048 bits or ECDSA of at least P-256, signed with SHA-256 or stronger.